**Reference card: events and fields for Managed Agents custom tools**

A custom tool in Claude Managed Agents is client-side. Anthropic does not execute it. Your application does, and the two sides coordinate through session events.

| Name | Sent by | Meaning |
|---|---|---|
| `agent.custom_tool_use` | Session | A request to run a custom tool, carrying the tool's inputs |
| `evaluated_permission` | Session (a field on that event) | Whether the client may run the call |
| `user.tool_confirmation` | Your application | The answer to a call marked `ask` |
| `user.custom_tool_result` | Your application | The output of a call you ran |
| `session.status_idle` | Session | The session is paused; `stop_reason.event_ids` lists the calls to answer |

**Reading `evaluated_permission`.** With `allow`, run the tool and return a `user.custom_tool_result`. With `ask`, send a `user.tool_confirmation`, and run the tool only if you approved it. A denied call gets neither an execution nor a result.

**When work resumes.** The session carries on after every blocking call has been resolved. Async tools change what you observe, since the session's status can remain `running` while their calls are outstanding.

**Using the idle event after a reconnect.** A client that reconnects to a paused session finds its to-do list in `stop_reason.event_ids` on the most recent `session.status_idle`. Drop an entry when the call's thread has terminated, or when the call already shows a result that came from somewhere other than your client. The list is not guaranteed complete with async tools: a waiting call might be missing from the latest idle event.